A junior developer at a language school is typing out caption state for a video classroom and asks a colleague, "What shape should one line of captions have?"

The Zoom plugin in anthropics/knowledge-work-plugins answers this in its React `LiveTranscription` example for the Zoom Video SDK for Web. Each caption is a `TranscriptionEntry` with five fields:

```typescript
interface TranscriptionEntry {
  displayName: string;
  text: string;
  timestamp: number;
  isFinal: boolean;
  source: string;
}
```

`displayName` is the speaker's name, and `text` is what was transcribed. The `timestamp` number lets the component sort captions in time order. `isFinal` separates finished captions from interim ones that are still updating, and it is set from the `done` flag of the `caption-message` event. `source` carries the value from that same payload, which is either `'caption'` or `'translation'`.